Missing `actor_sub` and `actor_iss` claims in agent tokens (issued through agent identity on a self-hosted Claude Managed Agents server) can trace back to the single sign-on issuer's entry in `auth.issuers`. If its `subject_claim`, the claim identifying the caller, is neither `sub` nor `oid`, those two claims are omitted while `stable_subject` keeps its default of `false`. Change `stable_subject` to `true` only when your provider never alters a person's value of that claim and never reassigns it, because the server performs no check.